**Q: I match on every value of `AssistantMessageError` in the Python Agent SDK, yet I just received `max_output_tokens`, which isn't in the Literal. Is the type incomplete?**

The Literal doesn't cover everything the underlying CLI process can emit. It's the type of the `error` field on `AssistantMessage` and lists six values:

```python
AssistantMessageError = Literal[
    "authentication_failed",
    "billing_error",
    "rate_limit",
    "invalid_request",
    "server_error",
    "unknown",
]
```

The Claude Code CLI can send other error types, and `max_output_tokens` is one of them. The SDK passes the string through unmodified rather than converting it. Treat any value outside those six the way you treat `unknown`, for instance by adding a fallback branch that runs the same handler. For the full set of values the CLI can emit, look at the TypeScript `SDKAssistantMessageError` type.